Continues on a Claude API message thread, the later calls that send only new messages, each need the ID of the last response. That dependency means a thread cannot be timed from unrelated standalone calls. Its effect is measured over whole conversations instead, and there are two places to do so: on an eval, or in the timing that the application itself records.